**Two sources of truth in one MCP request**

A gateway or load balancer may pick a route from a request's headers, while the Model Context Protocol (MCP) server behind it acts on the JSON-RPC body. If the two disagree, these components are working from different information, which can lead to security vulnerabilities and errors. That risk is the rationale SEP-2243, dated 2026-02-04, gives for making servers that process the body reject Streamable HTTP requests whose mirrored headers, like `Mcp-Method` and `Mcp-Name`, fail to match it.